Along with a monthly look back at their usage, Claude users gained two optional controls in the changelog entry of July 9, 2026. Neither is required, so a person chooses whether to set them. The monthly recap, announced in beta, is named Reflect, and the two settings introduced beside it are break reminders and quiet hours.